**A proxy in front of our app closes connections after 15 silent seconds. Will that hurt streamed strict tool calls from Claude Opus 5.6?**

It can. When you stream structured outputs or strict tool use from Claude Opus 5.6, output arrives in larger pieces, and up to 30 seconds can pass between events. A 15-second idle timeout may cut off a healthy stream, so raise it.

Also decide what happens to a tool call that never completes. If no `content_block_stop` event arrives for a call, discard it. Don't execute it, and don't send it back to the API in the next request. A stream with such an unfinished call can end with an `error` event, so your reader should be ready for that.